Task 5 (Report Assembly) of the initiating-coverage skill, from Anthropic's anthropics/financial-services repository, gives Claude specific content targets. Projection assumptions get 2,000-3,000 words with product-by-product detail, and scenarios get 1,500-2,000 words with specific Bull/Base/Bear parameters. The Company 101 sections from Task 1, 6-8K words of company research, are to be copied verbatim. Claude is also told to insert all 25-35 charts from Task 4 and to extract every financial table from Tasks 2 and 3.